**Q: Drawing a data-flow diagram for our Claude CMEK setup. I've got one arrow carrying our key to Anthropic and another carrying our content to the KMS. Look right?**

Both arrows should go. With customer-managed encryption keys (CMEK), your key never leaves your key management service (KMS), and Anthropic keeps no copy of it. Your data never goes to the KMS either.

Draw a single two-way arrow between Anthropic and your cloud and label it "data keys." These are the keys Anthropic uses to encrypt your stored data, and they cross over so that your key can wrap or unwrap them. Your key stays in the box for your cloud, and the stored data stays in the box for Anthropic.